Every organization on Claude Models on Google Cloud (Anthropic managed), and every one on Claude Platform on AWS, sees the same tier text regardless of its usage tier: **Custom tier**. Those organizations remain subject to the monthly spend caps of Start, Build and Scale, though details like counting spend and raising the cap differ by platform. The place where this text appears is the Rate limits page of the Claude Console, `platform.claude.com/spending/rate-limits`, which displays an organization's tier and current limits.